**Honestly, I just paste our team conventions at the top of every prompt I send my Claude Agent SDK agent. It works fine. Why would I bother with a CLAUDE.md file?**

Pasting works, but it repeats the same explanation in each interaction. CLAUDE.md is a file of persistent memory and instructions that Claude Code reads automatically from the project directory when the agent is initialized. According to the Claude Cookbook tutorial "The chief of staff agent" (September 12, 2025), it lets you define project context, team preferences or standards a single time.

The tutorial gives two benefits. Agent behavior stays consistent, and token usage drops because redundant explanations are avoided. Your conventions would move out of the prompts and into CLAUDE.md in the directory that `cwd` points to.